**Q: New memory or legacy memory in Claude: how do I tell which I have?**

Open Claude's settings and check the labels. What you look for depends on your Settings layout.

You're on the **new** memory experience if you see **Settings > Memory**, or if the updated Settings layout shows a **Memory from chats** setting in **Settings > Your Claude**.

You're on the **legacy** memory experience if **Memory** appears in **Settings > Capabilities**, or if the updated Settings layout shows a **Generate memory from chat history** setting.

The new experience is available on Free, Pro, Max, Ultra, Team, and Enterprise plans, while a small number of Team and Enterprise organizations still use the legacy one.